The `access_denied` error reaches your app on the redirect during signing in with Claude, a Beta Service, and it covers both a person who declined the request and a person who isn't able to approve it. Handle it by telling the person that the sign-in didn't complete, in wording that doesn't presume a refusal. Then present a different way to log in to your app.